A freelance web developer wants a fixed monthly bill for her coding assistant and needs to know which tier fits how often she works. Kashyap Coimbatore Murali's Claude Code ROI guide (`claude_code_roi_full.md` in the `anthropics/claude-code-monitoring-guide` repository) compares three subscription plans by price and usage limit.

Claude Pro is listed at $20/month with a 1x usage limit, for individual developers who want predictable cost. Claude Max 5x is listed at $100/month for heavy users, at 50-200 Claude Code prompts per 5 hours. Claude Max 20x is listed at $200/month for power users, at 200-800 Claude Code prompts per 5 hours. The guide adds that annual discounts may be available for subscription plans.

To choose, she can count the prompts she sends in a typical five-hour stretch and compare that number with the two Max ranges.